An estimator at a job shop finds a complete list of operations and times for a bracket, but it was written for an older drawing. The part has since been revised. Reusing those times would save her an afternoon.

The quote-build skill in Anthropic's Claude for Manufacturing plugin rules this out. A routing, the record of operations and hours for a part, is the top rung of the skill's hours ladder only when it matches the current revision. A routing for a superseded revision "is not an estimate of anything." The skill shows it as superseded and never prices from it. Without a current-revision routing, the hours for each operation come from the next available rung in `hours-ladder.md`: recorded closed-job actuals, else hours derived from the confirmed geometry estimate, else first principles.